**Q: We moved our Claude structured outputs code to Amazon Bedrock. Will our check for the `schema_enforcement_failed` stop reason work the same there?**

No, Amazon Bedrock surfaces the failure differently. On the Claude API, models later than Claude 5.5 can report output that doesn't match your schema as a 200 response with that stop reason. On Bedrock, the request returns a 400 error instead, and a streaming request ends with an error.

For JSON outputs, you can recognize the 400 error by its text, which says "the response could not be completed to match the schema." A stream can be less informative, since its error might not give the reason. Put the Bedrock handling in your error path, and don't depend on the streaming error to name the cause.